**What should my switch statement do with a label `type` it doesn't recognize?**

Fall back to `not_checked`. Claude's Compliance API defines four `type` values for `purview_sensitivity_labels`, its Microsoft Purview label field (beta, Claude Enterprise): `found`, `unreadable`, `not_applicable`, and `not_checked`. Handle any other value as `not_checked`.

That value means Anthropic didn't read the file's labels, as happens with files over 30 MiB, or that the read didn't finish. In Python:

```python
KNOWN = {"found", "unreadable", "not_applicable", "not_checked"}

def label_status(file):
    labels = file.get("purview_sensitivity_labels")
    if labels is None:
        return None  # no answer recorded
    return labels["type"] if labels["type"] in KNOWN else "not_checked"
```

An absent or `null` field is a separate case, in which Anthropic recorded no answer.